**Q: Has anyone with long hands-on experience said how flexible the Claude Agent SDK is?**

StackBlitz, the company behind the Bolt app builder, was one of the earliest teams to go all in on the Claude Agent SDK, according to Anthropic's case study on Bolt. Its Founding Engineer, Dominic Elm, said that the way the SDK is currently shaped "just allows you to build almost any workflow." His view comes from extended experience building on it. The case study offers Bolt's design system agent as an example: an autonomous workflow that reads a company's design sources for around 53 minutes on average, which is a different kind of task than a typical five-minute prototype build.